One login that covers both a connector in Claude and a company's website is one reason to accept Claude accounts. Another is a shorter path for newcomers, who skip making separate credentials and so drop off less at sign-up. User acquisition is a third: when a connector has a Verified listing, people register from inside Claude as they add it. All three come from Sign in with Claude, a beta feature of Claude Platform.